**Q: I'm new to Zoom's Windows Meeting SDK and trying out Custom UI mode. What kinds of video tiles can I put in my window? Is there one for showing my own camera before joining?**

There is. The SDK calls these tiles video elements, and the partner-built Zoom plugin in anthropics/knowledge-work-plugins describes three types for Custom UI:

- The active speaker element, `VideoRenderElement_ACTIVE`, follows whoever is currently speaking.
- The normal element, `VideoRenderElement_NORMAL`, shows a specific participant's video.
- The preview element, `VideoRenderElement_PREVIEW`, shows the local camera preview before joining and is used for pre-meeting camera setup.

The preview element is the one you are after. You choose the kind through the type argument when you create the element on the video container with `pContainer->CreateVideoElement(&pElement, type)`.